**How do I open the right Claude Console organization from Google Cloud?**

*I clicked a Console link while setting up Enterprise Frontier Safeguards for Claude Models on Google Cloud (Anthropic managed) and I suspect I landed in the wrong organization. How can I tell?*

A Claude Console link opens in whatever Anthropic organization your browser is currently signed in to, so that can happen. Enter from Google Cloud before following such links:

1. Go to Claude Platform in the Google Cloud console (https://console.cloud.google.com/agent-platform/claude-platform) and choose your project.
2. Select **Anthropic managed**.
3. Click **Open Claude Console**.

Then verify under **Settings** > **Organization**. The **Google Cloud project number** row has to display your project's number, which is different from its ID. When the row is absent altogether, you're most likely in some other organization.